Your organization's IP allowlist, if it has one, needs an entry for the forward proxy's egress address before a Claude Enterprise MCP tunnel runs through your network's HTTP forward proxy. Two more prerequisites apply to any install. You need the address of a forward proxy that permits the tunnel stack's connections to Anthropic, and you need a path for the remaining outbound connections, image pulls being one example.